**Tracking file changes so they can be rewound (Python Agent SDK)**

Rewinding file changes relies on those changes being tracked, and the Python Agent SDK leaves that tracking off by default. An application that wants it passes `enable_file_checkpointing=True` when constructing `ClaudeAgentOptions`. The example switches it on for a `ClaudeSDKClient` session that uses the `acceptEdits` permission mode.

```python
import asyncio
from claude_agent_sdk import ClaudeSDKClient, ClaudeAgentOptions


async def main():
    options = ClaudeAgentOptions(
        permission_mode="acceptEdits",
        enable_file_checkpointing=True,
    )
    async with ClaudeSDKClient(options=options) as client:
        await client.query("Refactor the web server")
        async for message in client.receive_response():
            print(message)


asyncio.run(main())
```